The Google Calendar connector's approval choices work differently on Claude Team and Enterprise plans. An Owner or Primary Owner can limit the choices available to users. In addition, Claude can still ask before it makes a calendar change on these plans, even when the tool's permission is **Always allow** or the permission mode is **Auto**, two settings that otherwise let Claude act without asking.